**Q: How does the corporate-legal tabular-review skill actually get data into Google Sheets?**

The Google Sheets output spec for the tabular-review skill, in Anthropic's claude-for-legal repository, lists three paths in order of preference:

1. A Google Sheets MCP (Model Context Protocol) connection, if a `gdrive` or `gsheets` MCP with write/create capability is connected.
2. The Google Sheets API via ADC (Application Default Credentials).
3. A fallback in which Claude writes CSV files for you to import manually, along with a `format-instructions.md` file so you can apply the color coding and data validation by hand.

Claude is told not to assume write access that it hasn't verified. It should check first and fall back gracefully to the next path when access is missing.